**Q: Zoom Video SDK token fields?**

A Zoom Video SDK JWT (JSON Web Token) carries six claims, as listed in the Video SDK authorization reference in the partner-built Zoom plugin for Claude. `app_key` is your SDK Key. `tpc` is the topic, meaning the session name. `role_type` is 0 for a participant and 1 for a host. `user_identity` is a unique user identifier and is marked optional. `iat` is the issued-at timestamp and `exp` is the expiration timestamp. The reference builds the payload like this:

```javascript
const payload = {
  app_key: SDK_KEY,
  tpc: topic,
  role_type: role,
  user_identity: userIdentity,
  iat: iat,
  exp: exp
};
```